Polls and quizzes in a Zoom Meeting SDK app are reached with `GetMeetingPollingController()`, giving `IMeetingPollingController`. Sharing documents during a meeting uses `GetMeetingDocsController()` and `IMeetingDocsController`, and a collaborative whiteboard uses `GetMeetingWhiteboardController()` and `IMeetingWhiteboardController`. Emoji reactions lead to `GetMeetingEmojiReactionController()`, whose interface is `IEmojiReactionController`, and webinar Q&A leads to `GetMeetingQAController()` and `IMeetingQAController`. The singleton hierarchy guide in the Zoom plugin (anthropics/knowledge-work-plugins) restricts all of them to Windows.